# Troubleshooting: the spinner freezes while a Claude tool loop runs

**Applies to:** Python tool loops on the Claude Messages API. The fix below dates from September 2026 and was written for Claude Sonnet 5 (`claude-sonnet-5`), so results may differ on newer models.

**Symptom.** A user asks your agent a question and watches a spinner, or a fixed "thinking..." message, for something like eight seconds. Nothing on the screen changes until the answer appears.

**Cause.** A tool loop is the code that sends a request to Claude, runs the tool that Claude asks for, and continues until there is an answer. If it calls `client.messages.create(...)`, it sends each request, waits, and receives a finished response. Several things happen during the wait: Claude picks a tool and writes the input for it, your code runs the tool, and Claude writes the answer. Because your code sees a response only once it is complete, the UI has nothing to show while Claude writes.

**Fix.** Find the place where the loop sends its request and change the method from `client.messages.create(...)` to `client.messages.stream(...)`. Your code then receives the response piece by piece, before it is finished. A support agent that answers questions about projects can display "Looking up project..." as soon as Claude picks the lookup tool, in place of the generic message.

**Will the change break the code that handles responses?** It does not have to. After the stream ends, call `stream.get_final_message()`. It returns the finished response as the same kind of object that `client.messages.create(...)` returns, so the rest of the loop stays as it was.